**When merging can't restore a Claude Desktop policy**

On some devices Claude Desktop's policy values are never combined with the Claude Code managed settings, and the missing limits have to be written into those settings directly. The limits to add are the ones that Claude Desktop lists in its policy message or its warning. Once added, they also govern Claude Code in that computer's terminal and IDEs. This is the situation when the managed settings come from a `policyHelper`, and the place to make the change is the helper's returned output.